# Code review: a script that approves Claude API spend limit increases

A teammate submitted a shell script that calls the Claude API's beta Approve Spend Limit Increase Request endpoint. The goal is a $500.00 monthly limit for the requesting member of an organization billed in USD. The submitted request body was:

```bash
-d '{"amount": 500, "period": "monthly"}'
```

**Comment 1: `amount` has the wrong type.** The parameter is a non-negative integer written as a decimal string. It needs quotation marks.

**Comment 2: `amount` has the wrong unit.** The value counts minor units of the billing currency, which means cents for USD. Quoting the number as `"500"` would set a limit of $5.00. The intended $500.00 is `"50000"`.

The corrected call is:

```bash
curl https://api.anthropic.com/v1/organizations/spend_limit_increase_requests/$SPEND_LIMIT_INCREASE_REQUEST_ID/approve \
    -H 'Content-Type: application/json' \
    -H 'anthropic-version: 2026-10-21' \
    -H "Authorization: Bearer $ANTHROPIC_API_KEY" \
    -d '{"amount": "50000", "period": "monthly"}'
```

**Comment 3: the spend figure is not always an integer.** Later, the script does this:

```bash
spent=$(jq -r '.spend_summary.period_to_date_spend' response.json)
remaining=$((50000 - spent))
```

Bash arithmetic handles only integers, but `period_to_date_spend` can carry fractional minor units, such as `"12050.5"`, with up to three decimal places. Use decimal arithmetic. The field also reads `"0"` when the spend reading is temporarily unavailable.

**Comment 4: read the limit from the response.** The `spend_summary` object, the member's effective-limit report row, provides `amount` and `currency`, along with `actor`, `auto_raise`, `period`, `period_to_date_spend`, `scope`, `source` and `spend_limit_id`. Use its `amount` in place of the hard-coded number, and allow for `spend_summary` or its `amount` being `null`.